An effective prompt becomes reusable and contextual when it activates only for the type of task it was written for and adds no permanent load to the context window. Anthropic asks developers to picture prompts and contextual resources working this way, supplying specialized guidance on demand. In its November 12, 2025 article on frontend design, Anthropic calls this picture the essential mental model for Claude Skills.